Website Auditor, a plugin on the Claude marketplace, returns four kinds of results by its listing's account. The first is an AI-visibility score, where AI visibility refers to how a website shows up in assistants such as ChatGPT, Perplexity, Claude and Gemini. The other three are what changed over time, competitor comparisons and specific fixes.